**What should my handler do on `thread_not_found` when delivering an async tool result, and is one recovery enough for the rest of the conversation?**

Start a new message thread. Take your own stored copy of the conversation and replay it in a new create request (the Claude Messages API request that begins a thread), with the result included. A create request accepts every result that a request without `thread` accepts.

One recovery may not be the last. The replacement thread can expire as well, and on some threads every request that carries a later result returns the same 404 error again. Keep the handler active for the whole conversation and keep your copy of the messages current. If most late results would outlive their thread, send the conversation without `thread`.